**Q: Already approved the MCP server in my project's `.mcp.json`. Claude Code is asking again. Why?**

Check the spelling of the approval entry. Claude Code 2.1.323 (November 12, 2026) changed approvals for project MCP (Model Context Protocol) servers, the ones defined in `.mcp.json`, to match the server's exact name. An approval entry written in another spelling of that name no longer counts, and Claude Code asks again. Compare the name in your approval entry with the server's name in `.mcp.json`; from that version on, the two have to be the same for the approval to apply.